The AI-native software development lifecycle (SDLC), as the Claude Academy AI-native SDLC playbook describes it, has two defining commitments. First, human judgment stays central to the process even as more advanced models and harnesses transform how software is built. Second, the approach takes into account the governance and regulation requirements that large enterprise organizations have.